`--retire-at`, `--kill-session-after-min` and the idle timeout are points at which a Claude Code self-hosted runner releases a session (public beta, Team and Enterprise plans). At each, the ordering rules for the `post-session` hook apply: on v2.1.236 or later, an idle session is released after the hook completes, and a session waiting on a prompt is released before the hook runs. The `--kill-session-after-min` limit follows these rules only on v2.1.260 or later. A `SIGTERM` drain differs in that the runner holds the session lease until the hook finishes.